**Glossary: Terms from Deepgram's work with Claude**

These entries explain names and phrases used in Anthropic's case study of Deepgram, a North American software startup that builds speech models.

**DG2.** This is Deepgram's name for rebuilding itself as an agentic company, undertaken after it concluded that the alternative was being out-shipped.

**Engineering surface.** The phrase covers everything Deepgram's engineers work on: inference, APIs, SDKs, billing, integrations, infrastructure and apps. Traditional workflows could not cover it fast enough.

**AI-native.** Kris Efland, Deepgram's VP of Engineering, used this term for how rivals were building. "Our competitors and startups we haven't even heard of yet are building AI-native now, and the cost of code generation is approaching zero," he said, adding that customers follow whoever ships.

**`SKILL.md`.** A reusable solution at Deepgram takes this form. Non-coding work runs the same way, with Slack messages turning into Asana tickets or incident investigations.

**`deepgram/agents`.** Skills go into this shared repository so that the whole company can use and improve them.

**Incident-response skill.** At Deepgram this is Claude Code with Loki and Prometheus access. An engineer pointed it at a sustained text-to-speech degradation that a customer had reported, and it correctly found a low-baseline server-side stream error rather than an outage.

**Reconnect-on-1011.** The incident-response skill gave this exact client-side fix in that case, and its answer corrected the engineer's earlier guess.

**"Sent using Claude."** The reply to that customer carried this signature.